A concert-ticketing company answers quick questions with Claude Haiku 5.5 and still handles refund disputes with Claude Opus 4.6, both on the Claude API. It wants one way to summarize long chats whenever an issue is resolved.

On-demand compaction covers both models. The application sends `"compaction": {"type": "summarize"}` with the `compact-2026-09-04` beta header and gets back a summary block to continue from. On the Claude API, the feature is in beta on the Messages API for:

- Claude Haiku 5.5
- Claude Sonnet 4.6, 5, 5.5 and 5.6
- Claude Opus 4.6, 4.7, 4.8, 5, 5.5 and 5.6
- Claude Mythos Preview and Claude Mythos 5, 5.1 and 5.2
- Claude Fable 5, 5.1 and 5.2

Model lists differ on other platforms, such as Amazon Bedrock, so this list holds for the Claude API specifically.